**Adding the Prior Auth Review sample skill as an individual user**

The Prior Auth Review sample skill can be added in Claude.ai by an individual user in a few actions. The user opens skills in Claude and selects Add, then chooses the upload option and selects the skill zip file. The zip file should already have been downloaded, reviewed thoroughly and edited to fit the user's workflow. If skills or Add is missing, the "Code execution" setting needs checking, or the team admin on a Team or Enterprise plan.